An accounts-payable team extracts invoice fields with a Go program that needs Claude's replies in a fixed shape. Its developer, Grace, wrote the code in late 2025 and put the format in `output_format`. Newer code from a coworker uses a different field, and she wonders which one is right.

The feature is Structured Outputs, and the Anthropic Go SDK (anthropic-sdk-go) gained it in two steps. Version 1.18.0 (2025-11-14) added support for the structured outputs beta, which is the stage her code dates from. Version 1.20.0 (2026-01-29) added Structured Outputs in the Messages API and moved the message format so that it is sent in `output_config` rather than `output_format`.

Her coworker's code follows the newer arrangement. When Grace upgrades to 1.20.0 or later, `output_config` is where the format belongs.